The intensive is the 4-day first stage of Anthropic's Frontier Deployed Engineer Residency. Residents spend three days in person building a Claude system for a simulated enterprise, taking it from the first customer request through security review to handover. On the fourth day they are graded on a new scenario. Those who pass earn their first badge, Claude Resident Engineer.